# Migration notes: retiring a hand-built MCP client

A Python service has so far used its own client code to talk to a remote Model Context Protocol (MCP) server. The team moves to the MCP connector, a beta feature of Claude Platform in which the Messages API connects to remote MCP servers itself, so the service no longer needs a separate MCP client.

The connection details become a server definition inside the request:

```python
client = anthropic.Anthropic()

server = {
    "type": "url",
    "url": "https://example-server.modelcontextprotocol.io/sse",
    "name": "example-mcp",
    "authorization_token": "YOUR_TOKEN",
}

response = client.beta.messages.create(
    model="claude-opus-5-6",
    max_tokens=1000,
    messages=[{"role": "user", "content": "What tools do you have available?"}],
    mcp_servers=[server],
    tools=[{"type": "mcp_toolset", "mcp_server_name": "example-mcp"}],
    betas=["mcp-client-2025-11-20"],
)
```

This request exposes every tool on the server with default configuration.

Four points came up while mapping the old settings to the new fields:

1. **Address.** The required `url` string must start with `https://`, so an address written with `http://` does not qualify.
2. **Kind.** The required `type` string has one supported value at present, `url`.
3. **Label.** The required `name` string must be unique, and exactly one MCP toolset in `tools` must reference it. Here the `mcp_toolset` entry does so through `mcp_server_name`.
4. **Token.** The team's server is authenticated, so its OAuth Bearer token goes in `authorization_token`. For a server that requires no token, this optional string field can be left out.